**I've been keeping `max_tokens` as small as possible on Claude API calls so we don't burn through the output token rate limit. Is that still worth doing?**

No, it gains you nothing on rate limits. The Claude API's output tokens per minute (OTPM) limit is applied in real time, and it counts only the tokens the model really generates. The ceiling you request isn't charged against it. If you allow a large maximum and the reply turns out short, only the short reply counts toward OTPM. You can set `max_tokens` higher with no rate limit penalty.

The parameter's spelling depends on the SDK language: `maxTokens` in Java and PHP, and `MaxTokens` in C# and Go.